**Knowing that an agent is progressing through extended thinking**

A client watching a Managed Agents session through the Claude API's beta event stream can tell that the agent is moving forward with extended thinking, but it will not find thinking content in the event that reports this. That event holds just a `type`, a unique `id`, and a `processed_at` timestamp in date-time format. It works as a progress indicator and carries nothing else. Its `type` value is `agent.thinking`.